**Q: My MCP server samples, gets a tool call back, runs the tool, then samples again with the result. It's a lot of plumbing! Did anyone consider having the client run that loop?**

SEP-1577 (Sampling With Tools, created 2025-09-30) considered it as a possible follow-up, outside its own scope. In that design the Model Context Protocol client would call the requesting server's tools itself in an agentic loop. Your server would allowlist its own tools in the sampling request (`sampling/createMessage`) using a dedicated tool definition, sketched in TypeScript as:

```typescript
{
  type: "server-tool"; // MCP tool from same server.
  name: string;
}
```

The server would then no longer need to call tools itself or inject tool results into follow-up sampling calls. SEP-1577 did not add `server-tool`; what it enabled is the server-run loop you describe.